**Claude apps gateway startup warnings about `availableModels`**

The Claude apps gateway's startup warnings about `availableModels` were added in Claude Code 2.1.284. They concern a managed policy and fire in two situations. The first is when the policy's `availableModels` is empty. The second is when `availableModels` leaves out the model that Claude Code starts on and the policy does so without setting `model` or `enforceAvailableModels`.